**Version 5.2 can advise 5.1, but not the reverse**

Advice flows in one direction between two generations of Fable and Mythos models in the Claude API's beta advisor tool. An executor (the request's model) at version 5.1 may consult either family at 5.1 or 5.2, which gives four choices. An executor at version 5.2 has two choices, and naming a 5.1 model or anything else as advisor produces a 400. No Opus, Sonnet or Haiku advisor is valid for either generation. The four-choice executors are `claude-mythos-5-1` and `claude-fable-5-1`; the two-choice executors, which are also their own two choices, are `claude-mythos-5-2` and `claude-fable-5-2`.